**Q: Checking my understanding: getting images out of a PDF with `pdfimages` is a lot quicker than rendering each page, and previews don't need high resolution. True?**

Both points match the image extraction tips in the pdf skill's advanced reference in Anthropic's anthropics/skills repository. It says `pdfimages`, part of poppler-utils, is much faster than rendering pages. On resolution, it advises using low resolution for previews and high resolution for final output. In the reference's own examples, resolution is set with `-r` in `pdftoppm` and with `scale` in pypdfium2's `page.render`. The first command below extracts images directly, and the second converts pages to PNG at a chosen resolution:

```bash
pdfimages -all document.pdf images/img
pdftoppm -png -r 300 document.pdf output_prefix
```